Given one pre-existing memory store and between 1 and 100 earlier sessions, Claude can handle each in its own way. It checks the store, removes duplication and restructures it, while it searches the session transcripts for patterns and insights worth adding to the result. Claude Managed Agents packages this work as an asynchronous job known as a dream, available on the Claude API as a research preview.